**How do I get to the saved memory for one particular workspace or channel in Claude Tag?**

Start from the **Channels** tab under **Claude's access** and open the page for the workspace or channel you want. Then open that page's **⋯** menu and choose **View memory files**, if the menu lists it. The files show what Claude has saved for that workspace or channel.

Two conditions apply. Memory files exist for each workspace, but for a channel only when that channel has memory of its own. The **View memory files** option also isn't guaranteed to appear in every **⋯** menu. Owners of the Claude organization have a second route, the **Memory** tab of the Activity page, which shows each scope's memory files.